Two conditions share one checkbox for anyone adding a setup, skill or demo to Anthropic DevRel's Claude Code playground: the pre-flight scan has to pass, and the README written for the entry has to follow the template kept at `_template/README.md`. Meeting only one of them leaves the item incomplete. The checkbox is the sixth of seven in the pre-flight checklist of the pull request template in the GitHub repository anthropics/claude-code-playground.